**Q: Zoom Video SDK for Linux: which calls turn on my own audio, video and screen share, and which one posts to chat?**

Each action goes through a helper, an object fetched from the SDK that controls one feature. The Zoom plugin's singleton-hierarchy guide maps them this way: `getAudioHelper()->startAudio()` starts your audio, `getVideoHelper()->startVideo()` starts your video, `getShareHelper()->startShare()` shares your screen, and `getChatHelper()->sendChatToAll()` sends a chat message. All four cover things that you do yourself. Receiving another participant's raw video or share is a separate job, handled by subscribing to that user's pipes. In the code below, `sdk` is the `IZoomVideoSDK*` from `CreateZoomVideoSDKObj()`.

```cpp
sdk->getAudioHelper()->startAudio();
sdk->getVideoHelper()->startVideo();
sdk->getShareHelper()->startShare();
sdk->getChatHelper()->sendChatToAll("Hello!");
```